Which AWS procedure applies is the first thing an engineer at a wine-pairing app needs to settle. Her team calls Claude, runs on AWS, and wants its Claude workspace protected by an encryption key of its own.

The feature is customer-managed encryption keys (CMEK), and it has two AWS setup paths. She can identify hers by opening the Claude Console and reading the sidebar. If the words **Account managed by AWS** appear, the organization follows the Claude Platform on AWS procedure. If they don't, "Set up CMEK with AWS KMS" is the procedure to use instead.

Her sidebar does show the label. On the Claude Platform on AWS path, she creates an AWS KMS key inside her company's own AWS account and then attaches that key to a workspace.